A Markdown draft titled "Dashboard Requirements Draft" that Claude produces in a claude.ai chat is a versioned document, and the Claude Compliance API reports it with an `id`, a `version_id`, a `title` and an `artifact_type` of `text/markdown`. Claude Enterprise organizations see such documents, whether newly generated or updated, in the `artifacts` array of a message from Get chat messages, usually an assistant message. The array has gaps to plan for: it excludes code artifacts (ID prefix `cart_`), may lack Research feature reports, and is sometimes `null`.